A maintainer who has just inherited a claims-review setup notices that a download of one state's rule text, which worked months ago, now fails. She wants to learn where the addresses are kept and why they broke.

In the fraud-detection skill of Anthropic's `anthropics/healthcare` repository, state Medicaid policy text is used to adjudicate detectors D4, D19, D20 and D23. It comes from 51 state sites built on about 7 distinct architectures. Each state has a config file, `state-policy/<st>.json`, holding four things: the `index` URL, the `docs[]` list, `fetchVia` and `siteArchitecture`. `STATES.md` has the full per-state table.

Breakage like hers is expected. The skill's REFERENCE-DATA.md warns that these configs go stale, for three reasons: sites restructure, doc IDs rotate, and monthly releases bump the path. Her first stop is the failing state's JSON file.